**New to Managed Agents. Once a scheduled deployment exists, can I see what it has run, and put it on hold for a while?**

Yes to both. A Managed Agents scheduled deployment has a run history, and it can be paused.

Deployments are also one of the resource types that `ant apply` manages from files, along with agents, environments, skills, memory stores and vaults. `ant apply` is a command in the `ant` CLI and needs version 1.30.0 or later.

Don't confuse pausing with `--prune`, which removes resources that the lockfile `claude-lock.json` lists but no file declares anymore. Watch that lockfile in CI too: if a run's `claude-lock.json` never reaches your default branch, the next run creates the new resources again, scheduled deployments included. If that first run also updated a resource, the next run refuses to apply instead.